Wei is building a study helper over a long chemistry textbook and has to decide where to cut the text before feeding parts of it to Claude. Should he slice it into pieces of the same length, or cut along the book's own headings?

Both are recognized ways of chunking text for Retrieval Augmented Generation (RAG), the technique in which a document is split into chunks and only the most relevant ones go into the prompt. One option divides the document into equal-sized portions. Another follows the document's structure, creating chunks from headers and sections. These are just two of many approaches, and each comes with trade-offs. Wei needs to evaluate them against his specific use case, the textbook and his students' questions, before settling the preprocessing step of his Claude API application.